**Ten minutes and one month in regulatory-legal**

Ten minutes of setup yields a working practice profile (the plugin's saved configuration), and a month of use yields one that reads as though the user wrote it. The improvement is said to come from tuning: when a skill's output seems wrong, a position usually needs adjusting, and a request such as "change my escalation threshold to Y" or "update my playbook to prefer X" has the relevant skill record it. These are claims made in the closing note of `/regulatory-legal:cold-start-interview`, from Anthropic's claude-for-legal repository.